A script that groups Claude Code Analytics API records by email address alone will not handle activity from people who authenticate with an API key. Those records identify the key by `api_key_name` and have the type `api_actor`, whereas records with `email_address` have the type `user_actor`. Both shapes live in the record's `actor` field, so the script should branch on its `type`, as this Python function does for a parsed record:

```python
def actor_id(record):
    actor = record["actor"]
    if actor["type"] == "user_actor":
        return actor["email_address"]
    return actor["api_key_name"]  # api_actor
```